*After a cleanup of old resources, our Claude Managed Agents schedule stopped producing sessions. What would the run history say if we broke one of its dependencies?*

Check `error.type` on the `deployment_run` records, which are written for each trigger attempt of a scheduled deployment. Example values are:

- `environment_archived_error`
- `agent_archived_error`
- `vault_not_found_error`
- `session_rate_limited_error`

Given your cleanup, the first three are the ones to look for, since their names point to an archived environment, an archived agent and a missing vault (the store for credentials). The fourth names session rate limiting. These four are examples and not a complete list, so code that branches on `error.type` needs a default case. Deployment runs are part of the Managed Agents beta (`anthropic-beta: managed-agents-2026-04-01`).